**Does putting uploads in their own workspace make them count as ZDR or HIPAA?**

*My understanding was that isolating files behind workspace-scoped keys is how you get those terms with Claude's Files API.*

No, those are separate matters. A dedicated workspace controls access: any API key with access to a workspace can reach every file uploaded to it, so a separate workspace with keys scoped to it keeps files apart. Eligibility is stated for the endpoint, and `/v1/files` is not eligible for zero data retention (ZDR) or for HIPAA.

An application whose data has to be handled under either arrangement therefore can't rely on the Files API to provide it. Uploaded files remain stored until they are explicitly deleted or hit their configured expiration.